**Can our team log in to a self-hosted Claude Managed Agents server with the company identity provider? I'm worried that turning it on will break scripts that use the server API key.**

Yes to the first, and your scripts are safe. Single sign-on is an optional feature available only with self-hosted Claude Managed Agents. With it, the server accepts tokens from your OpenID Connect identity provider and assigns roles according to group.

Enabling single sign-on doesn't retire the server API key, which keeps working. People can authenticate with identity provider tokens and receive roles from their groups while existing automation continues to call the server with the key.